Batches handle a failed prefix check quietly on Claude Sonnet 5.6. The prefix check confirms that the system prompt, tools and messages before a returned `thinking` block haven't changed. In a batch, a failing item returns no error by default, and the API can drop that item's failing thinking blocks. Outside a batch, the same failure returns a 400 error by default. For that reason, test append-only behavior on Sonnet 5.6 with requests that aren't batched.